**Deciding which support messages deserve more thought**

A home appliance company runs a support chat on the Claude API. It wants to spend little on order-status questions and more on tricky troubleshooting, but nothing in its code yet tells the two apart.

Varying effort per user turn fits this goal. Effort scales thinking and tool-call depth on Claude models that expose the parameter, and its per-message form, where accepted, keeps the cached prefix. Something still has to decide which turns are hard, and there are two options.

If the application knows the task type, for example because the customer tapped a "Troubleshooting" button, that label can choose the level. Otherwise a classifier can decide, but its own cost and its mistakes count toward the result.

This lever exchanges capability for cost, so the company should validate it on its eval, the test set that scores the chat's quality, and keep or revert the change on that evidence.